**`match.hosts` entries in Update Bundle Domain**

`match.hosts` lists the hosts that a Claude Tag Bundle Domain (a Bundle's network rule) covers when it is edited with the Claude API's beta Update Bundle Domain endpoint. Each entry takes one of two forms: a hostname, or `*.` followed by a domain. The wildcard form excludes the bare domain, so `*.example.com` does not cover `example.com`. Listing both entries covers both.

```json
{"match": {"hosts": ["example.com", "*.example.com"]}}
```